A public library's cataloguing service, written in Java, lets an agent describe donated books under a 50-cent limit. Librarians want to see how close a batch is to that limit, and the developer has been estimating it from token counts in a spreadsheet.

Claude Managed Agents (beta) already tracks it. The session object holds its `budget` and a `usage` object, and `usage.list_cost` is the consumed list cost, meaning spend priced at public list rates. In Java and PHP the field is `usage.listCost`; C# and Go use `Usage.ListCost`. Comparing it with the budget's `max_list_cost` (`maxListCost` in Java, with its amount in cents) gives the progress figure.

The display must allow for values over 100 percent. A session paused with `budget_reached` shows a cost at or slightly above the cap, such as `"53"` against `"50"`, because the request that crossed the cap finished before the pause.